An online tutoring service runs homework-help agents on Kubernetes with self-hosted Claude Managed Agents 0.15.0. Its engineer is preparing Helm values for release 0.20.0 and notices that the cluster's server Deployment is called `cma-onprem`, while newer releases say `cma-server`.

The `earlierNames` setting covers this. When you upgrade from 0.15.0 or earlier on Kubernetes, `helm upgrade` requires it in the server values file (`cma-server-values.yaml`). The value depends on the name of the server's Deployment:

- `true` if the Deployment is named `cma-onprem`
- `false` if the Deployment is named `cma-server`

The tutoring service's Deployment has the old name, so the engineer adds:

```yaml
earlierNames: true
```

With `true`, commands have to use the earlier object names. The engineer also leaves the line in the file after this upgrade, because the setting must be kept for later upgrades.